**Which well-known file do I edit for split metadata?**

*Doing split metadata for OAuth over a Claude Enterprise MCP tunnel. Which authorization server document gets the tunnel hostnames? Ours might have a realm in the issuer.*

Split metadata lists one hostname for browsers and a tunnel hostname for Claude, and the file that you change on the authorization server depends on your setup:

- Normally, edit `/.well-known/oauth-authorization-server`.
- If the server publishes nothing but `/.well-known/openid-configuration`, make the edits there.
- If the new `issuer` carries a path, add that path after the well-known name. For `/realms/example`, the document is `/.well-known/oauth-authorization-server/realms/example`.

The MCP server's `/.well-known/oauth-protected-resource` needs its own edit as well.